A game studio runs an agent that writes quest dialogue. To get one run without the house-style instructions, a developer left the system prompt out of her request, yet the session still had it.

That is how overrides work in Claude Managed Agents (beta). In an `agent_with_overrides` object, which adjusts an agent's configuration for one session, an omitted field is inherited from the agent version the session references. Removing a value takes an explicit `null`, or an empty array for list fields. For `system` and `skills`, this clearing rule has no exceptions, while `model`, `tools`, and `mcp_servers` each have one.

In the Python SDK, `null` is written `None`:

```python
bare_session = client.beta.sessions.create(
    agent={
        "type": "agent_with_overrides",
        "id": agent.id,
        "system": None,
        "skills": [],
    },
    environment_id=environment.id,
)
```

This session runs without a system prompt or skills, and it inherits the model, tools, and MCP servers.